A Clear Street user could ask Claude which positions are largest today across all accounts, or request the orders that were filled yesterday in a particular account. Other possible requests are a summary of an entity's profit and loss for the month, and a check on whether a stock such as TSLA is on the easy-to-borrow list along with which locates are open. All four are sample prompts from the marketplace listing for the Clear Street Studio connector.